**We have a Claude Tag rule that lets traffic through, and now we want it to refuse that traffic. What do I send?**

Change the rule's `action` with the Claude API's beta Update Bundle Domain endpoint. A Bundle Domain is a network rule of a Bundle, and `action` decides the fate of the requests it matches. `{"type": "allow"}` lets them through, while `{"type": "block"}` refuses them.

Sending the new `action` alone is not enough, because a change of `action` must come with `ports`, `methods`, and `path_patterns`:

```json
{
  "action": {"type": "block"},
  "match": {
    "ports": [443],
    "methods": ["GET", "HEAD", "OPTIONS"],
    "path_patterns": ["^/docs(/|$)"]
  }
}
```

The same three fields are required when you switch the other way, from block to allow.